**How to Prepare and Revise a Quote with the MGT Quoting Plugin**

These steps describe how a licensed insurance agent uses MGT Quoting, a Claude marketplace plugin for MGT small-business commercial insurance, as its listing presents the process.

1. **Confirm your access.** You need an MGT agency account that has quoting access. Sign in with your existing MGT credentials.

2. **Ask for a product.** Claude follows MGT's quoting steps for the product you request, beginning with the classification of the business.

3. **Answer Claude's questions.** The questions are limited to the details that the requested product needs.

4. **Let Claude draft and validate.** Claude creates a draft quote and validates it before rating, the step in which the quote is priced. Validation comes first and rating follows.

5. **Revise in conversation.** Three kinds of change are available: limits, coverages, and business details. If you ask for a different limit, for example, Claude re-validates the quote and then re-rates it. A correction to a business detail or a change of coverage is handled the same way.

6. **Pick the quote up in the portal.** Quotes are saved to your MGT agency account, so you can continue with them in the MGT agent portal.

The agency account matters at both ends of this sequence. It is the requirement for using the plugin, and it is also where the quotes you create with Claude are saved.